A contract-drafting service sends quick edits to one Claude model and long negotiations to another. Its developer copied the reasoning settings from the first route to the second, and the second now fails:

```text
adaptive thinking is not supported on this model
```

The `thinking` request field configures Claude's thinking in the Claude API, and what each value does depends on the model that receives the request. On some models, thinking stays off until `thinking` is set. This 400 error means that the model has only extended thinking, which is deprecated. The fix is to move to a model with adaptive thinking, the mode in which Claude skips thinking on requests it can answer directly, or to use extended thinking until then.

Before reusing settings, the developer reads `capabilities.thinking.types` from the Models API to see which values a model accepts. Anthropic's Thinking configuration reference describes each model's handling of each value.